Rafael, a backend developer, wants Claude Code to chart open bugs by component on a web page for his team. The bug data lives in a separate tool, so he exports it by hand and pastes rows into the terminal before asking for the chart.

The page he wants is an artifact, an interactive page that Claude Code publishes to a private URL on claude.ai. The pasting can be replaced by connecting MCP servers, which use the open standard MCP. With an MCP server for his tool connected to Claude Code, Claude can pull data into the artifact while it builds the page, because it builds from anything the session can reach, including the codebase and connected tools. Rafael connects the server, then asks for the chart in plain language. Artifacts need a Pro, Max, Ultra, Team, or Enterprise plan and a session backed by a claude.ai account.